Does Claude lose a recent exchange when its thinking has to go? It does not. On models with preserved thinking, `claude-opus-5-5` and `claude-haiku-5-5` among them, the turn is still read without that thinking. The question comes up once a developer's own summary or cut has removed older messages from a Claude API conversation, leaving the thinking in the surviving turns unable to pass the prefix check. The outcome is the same with either fix: stripping the thinking in your code, or sending the beta option `"drop_block"`.